**Q: I see two `description` fields when reading deployments with the Anthropic Terraform provider. I think the one inside `user_define_outcome` is the actual task the agent is given. Is that correct?**

Yes. In the `anthropic_beta_deployments` data source, `items.initial_events.user_define_outcome.description` is a read-only string stating what the agent should produce, and it is the task specification. It belongs to the `user_define_outcome` event, one of the events under `initial_events` that are sent to each session immediately after creation.

The other field, `items.description`, sits at the top level of each deployment and is a description of what the deployment does. When you want the task itself, follow the longer path through `initial_events` and `user_define_outcome`.